While setting up a bot to transcribe podcast planning calls on Zoom, Yuki considers switching off both camera and sound at join time, reasoning that the bot is only a listener. Half of that plan matches the reference example and half does not.

In the join example of the Meeting SDK Bot (Linux) guide, part of the partner-built Zoom plugin in anthropics/knowledge-work-plugins, the two flags on the `JoinParam4WithoutLogin` parameters get opposite values:

```cpp
JoinParam4WithoutLogin& param = joinParam.param.withoutloginuserJoin;
param.isVideoOff = true;   // Bots typically don't send video
param.isAudioOff = false;  // Need audio for transcription
```

`isVideoOff` is true because bots typically don't send video. `isAudioOff` is false because audio is needed for transcription. Both names are phrased as negatives, so false for `isAudioOff` means audio stays on. Yuki follows the example, keeping video off and leaving audio enabled.